An operations lead at a logistics firm added the company's Workato workspace URL to their Claude Team organization. Later, a colleague saw an entry with Workato's name and branding in the list, assumed someone had installed the wrong thing, and suggested deleting it and starting over.

Nothing is wrong. The entry is a custom connector, which links Claude to a remote MCP (Model Context Protocol) server and usually carries a "Custom" label. When its URL is on a domain that matches a listing in the Connectors Directory, it appears with that service's name and branding in place of the label. It is still the firm's own connector: it connects to the exact URL the owner entered and uses that server's tools. There is no need to remove it or add it again.